**Technical interview: three questions about programmatic tool calling**

An interviewer hiring for a Claude API integration role might probe programmatic tool calling, where code inside the sandbox of Claude's code execution tool calls the other tools in the request. Model answers follow each question.

*1. "Our handler only catches `execution_time_exceeded`. Which timeout does it miss?"*

It misses the per-cell one. In programmatic tool calling, each Python cell gets 90 seconds of wall-clock time. A cell that goes over produces a normal code execution result, not an error code: `return_code` is non-zero and the output includes a `detection_timeout` status message. The `execution_time_exceeded` error code covers a different event, a whole tool call outlasting the maximum execution time.

*2. "Would moving from `code_execution_20260120` to `code_execution_20260521` remove the 90-second limit?"*

No, the runtime under both versions is the same. The newer version's tool description informs Claude of the per-cell limit, which allows Claude to budget long-running cells. A weak candidate claims the newer version is faster or allows more time. On Claude Haiku 4.5, neither version offers programmatic tool calling at all.

*3. "Which Models API field tells us whether a model's sandbox code can call our tools? Is it the same one we check before attaching code execution?"*

They are different fields. The top-level `capabilities.code_execution` value reports whether code running in the tool can call the request's other tools. Whether the model accepts the code execution tool in the first place is reported by `capabilities.server_tools.code_execution.supported`. That nested value is the one to read before sending a request with the tool, and the top-level value shouldn't stand in for it.